A training manager at a logistics firm has an old slide deck and a long PDF about warehouse procedures. He would like a livelier web version with a few diagrams, and he has no wish to open an account with a hosting service or look after cloud storage.

The Send plugin, listed in the Claude marketplace, addresses both halves of the problem. Its listing says users can craft docs, slides, proposals, presentations, visuals, explainers and diagrams. It also says they can "Bring PowerPoint (PPT) and PDF artifacts to life, without managing hosting on Netlify/Vercel/S3."

The method is the plugin's basic one: the material is created as HTML in Claude, and Send publishes it as a sharable link. By the listing's account, the manager needs no Netlify, Vercel or S3 hosting of his own to manage.